The Novasol plugin for Claude highlights standout properties among the holiday homes it returns. Its Claude marketplace listing explains the reason: the user can go straight to a highlighted property's card, which is where photos, full amenity lists and booking options can be seen.